Which claude.ai plan should a landscaping franchise budget for if crew managers are to query its private job-quoting server from Claude? The developer asking has built the server on the Model Context Protocol (MCP) and wants it to stay inside the company network.

The matching feature is an MCP tunnel, which adds a private MCP server to claude.ai as a custom connector. In claude.ai, tunnels exist on one plan only: Claude Enterprise. Any other plan leaves them out.

Enterprise doesn't settle it alone. Tunnels are unavailable under some compliance configurations, and the HIPAA configuration is one of them. Anthropic also has to grant the organization access, which is requested through its Anthropic account team. If the franchise later wants the same server from the Messages API or Claude Managed Agents, that takes a separate MCP tunnel on Claude Platform.